**The three steps of the V2 session API**

The V2 session API, which TypeScript Agent SDK 0.3.142 removed, had a surface of three steps:

- `createSession()` or `resumeSession()` started or continued a conversation.
- `session.send()` sent a message.
- `session.stream()` got the response.

In 0.2.x code the first step appears under the exported names `unstable_v2_createSession` and `unstable_v2_resumeSession`.